Kenji, who teaches high school physics, has created his chat bot and copied its token. He is looking at an ordinary terminal prompt and is unsure where the install command belongs.

The install command of the Telegram plugin, which connects a Telegram bot to Claude Code, is a Claude Code command. It is typed inside a running session, so Kenji starts one first:

```sh
claude
```

Inside that session he enters:

```
/plugin install telegram@claude-plugins-official
```

Here `telegram` is the plugin and `claude-plugins-official` is the marketplace for Claude Code that it is installed from. Installing is the second step of the plugin's quick setup. Kenji still has to give the plugin's server the bot token and relaunch Claude Code with the channel flag.